A deck that has to impress visually needs more than a plain request for slides, because Claude otherwise leans toward a professional, conservative look. The remedy is explicit design direction covering palette, type and hierarchy, such as "Choose a sophisticated color palette with unexpected combinations that still feel trustworthy" or "Design like you're preparing this for a major foundation's investment committee." Two phrases that raise the design standard when added to a prompt for Claude are "portfolio-worthy execution" and "consulting-grade quality."